Reading a raw response as JSON, or iterating over its bytes, text or lines, took a detour in the `anthropic` Python SDK 0.x: the code had to write `r.http_response.json()` or `r.http_response.iter_bytes()`. Those older calls can stay as they are after an upgrade to 1.x. The shorter form is now possible too, because `APIResponse` and `AsyncAPIResponse`, returned by `.with_raw_response`, carry `json()`, `iter_bytes()`, `iter_text()` and `iter_lines()` themselves. Async clients write `await r.json()` and `async for chunk in r.iter_bytes():`.